**Hook events listed by the plugin-structure skill**

The plugin-structure skill, part of Anthropic's plugin-dev plugin, names nine available events for hooks in Claude Code plugins. A hook is an event handler, configured in JSON, that runs automatically when its event occurs. The events are:

- PreToolUse
- PostToolUse
- Stop
- SubagentStop
- SessionStart
- SessionEnd
- UserPromptSubmit
- PreCompact
- Notification